**We're on the investor side, not a startup managing its own cap table. Am I right that the Carta integration for Claude has something for us too?**

You are right. The Carta listing on the Claude marketplace addresses investors separately from cap table customers. Through the integration, investors can access four kinds of information: investment metrics, fund performance, accounting data and company financials. The listing says this access is instant. An investor could, for example, ask Claude about a fund's performance or a company's financials and have the answer draw on Carta data, without switching to another tool to find it.